Compaction substitutes a summary for the older turns of a long Claude API session, and the model writes that summary on the server. Writing it is a generation like any other, so it takes time. For latency, the main question is therefore which turn has to wait for the summary. Compaction also changes the model's view of the conversation, which is why recall of earlier content needs checking on an eval, the test set that measures output quality.